A contractor building a meeting bot on Linux has written two C++ callback classes, one for Zoom audio and one for video, but has not yet connected them to anything. He asks how to switch capture on.

The Raw Recording guide in the Zoom plugin, a partner-built Claude plugin in Anthropic's knowledge-work-plugins repository, shows two stages. He first gets the recording controller from the meeting service with `GetMeetingRecordingController()` and calls `StartRawRecording()`. He then subscribes his delegates, the callback objects that receive data. Audio takes only the delegate, while video also takes the `userId` of the participant whose video he wants and `RAW_DATA_TYPE_VIDEO`:

```cpp
auto recCtl = m_meetingService->GetMeetingRecordingController();
recCtl->StartRawRecording();

GetAudioRawdataHelper()->subscribe(new AudioRawDataDelegate());
GetRawdataRendererHelper()->subscribe(userId, RAW_DATA_TYPE_VIDEO, new VideoRawDataDelegate());
```

Here `AudioRawDataDelegate` subclasses `IZoomSDKAudioRawDataDelegate`, and `VideoRawDataDelegate` subclasses `IZoomSDKRendererDelegate`.